**One session with unreadable tags: skipped, or does the call fail?**

*I assumed that if the Claude Compliance API couldn't load tags for one local session in a list, it would return that session without them and carry on. Is that right?*

No, the request fails as a whole. Tags are user-set labels, such as a cost code, on local Claude Code or Cowork sessions in eligible Claude Enterprise organizations. When the Compliance API can't read the tags of even one session, the entire local session request comes back as a 503 error.

Handle that 503 by retrying the request with backoff, meaning that you wait before trying again. A single unreadable set of tags can affect a request covering many sessions, so put that retry logic around your list calls too.